On Claude Platform on AWS, List User Profiles (the beta endpoint `GET /v1/user_profiles`) is reached at a regional host, `aws-external-anthropic.$AWS_REGION.api.aws`. The curl call uses `--aws-sigv4` with your AWS access key ID and secret access key, and adds headers for the session token and the workspace ID. It lists the organization's user profiles.

```bash
curl https://aws-external-anthropic.$AWS_REGION.api.aws/v1/user_profiles \
    -H 'anthropic-version: 2026-10-21' \
    --aws-sigv4 "aws:amz:$AWS_REGION:aws-external-anthropic" \
    --user "$AWS_ACCESS_KEY_ID:$AWS_SECRET_ACCESS_KEY" \
    -H "x-amz-security-token: $AWS_SESSION_TOKEN" \
    -H "anthropic-workspace-id: $ANTHROPIC_AWS_WORKSPACE_ID"
```